`webhook-id` stays the same when Anthropic retries a delivery, which makes the header usable as an idempotency key: a value that marks repeated attempts as one operation. In Inference hooks (Claude Enterprise organizations only), the retry happens exactly once, after a 100ms delay, and only when the connection attempt fails. An AI security server deduplicates on the header and keys any stored verdict records on it. A Python `http.server` handler reads it like this:

```python
key = self.headers.get("webhook-id")
```